`proposed_normalization` is a `join_status` value in the claude-for-manufacturing plugin's consolidated dataset, marking a row that matches only once a proposed fix is approved. Until then the row is not joined. No total counts it as matched, and any figure that would use it appears as provisional, with both spellings and the fix awaiting a yes. The contract also separates two kinds of `unmatched` row by `mismatch_class`. Class 1 is an orphan, which the consuming skill names in its output. Class 7 is a date-window mismatch and is not an orphan.